ABC Legal's 15-person steering committee, drawn from finance, marketing, operations and development, included no software developers. CTO Brandon Fuller gathered them and had them clone the legal document delivery company's agent repository and build Claude Managed Agents using Claude Code. He wanted to prove that non-developers could build production agents themselves, since routing every agent through the dev team would cap how fast the company could move. The exercise was safe because the members filled in configuration and a prompt, and Managed Agents supplied the runtime.